**From `content_block_stop` and `message_stop` to TypeScript SDK handlers**

The Anthropic API signals finished output with SSE events, and the Anthropic TypeScript SDK's `MessageStream` maps them to handlers. When `content_block_stop` closes a content block, the finished `ContentBlock` is delivered through the `contentBlock` event. (A cut-off block on a beta stream with `resumption` enabled and the `resumption-2026-10-08` beta goes to `incompleteContentBlock` instead.) When `message_stop` closes a message, the finished `Message` is delivered through the `message` event. A further event follows that one and, for now, means the same thing: `finalMessage`.

```ts
// stream comes from anthropic.messages.stream({ … })
stream.on('contentBlock', (content) => console.log(content));
stream.on('message', (message) => console.log(message));
stream.on('finalMessage', (message) => console.log(message));
```